Analyzing user activity, navigating internal code, reading documents, searching enterprise knowledge, analyzing meeting transcripts and finding people are six jobs with one agent each. In that order, the agents are activity-analyzer, codebase-navigator, doc-reader, enterprise-searcher, meeting-analyzer and people-finder. All six come with the Glean plugin for Claude.